**Q: I've seen "input token management," "agent-loop efficiency" and "output token management" listed as Claude API cost levers. Aren't those three names for "use fewer tokens"?**

They target different places where tokens pile up. In the checklist from the Claude Cookbook guide "Cost Optimization on the Claude API," input token management means letting the model discover context via tools. Agent-loop efficiency concerns multi-turn work: the aim is to keep context from compounding as turns accumulate. Output token management concerns what the model generates, and it means handing the model tighter generation constraints. The three are steps 3, 4 and 5 of seven. They follow preparation and prompt caching, and they precede the Batch API and the final step, model selection and effort.